**My little command-line tool fires off an async Claude request and then closes the client at the end of `main`. Is it safe to close while the call is still running?**

No. With the Anthropic Java SDK, wait for async calls to finish before you close the client. A call still in progress at that point can fail with `RejectedExecutionException`. Keep each future and wait on it first:

```java
AnthropicClientAsync client = AnthropicOkHttpClientAsync.fromEnv();

MessageCreateParams params = MessageCreateParams.builder()
    .maxTokens(1024L)
    .addUserMessage("Hello, Claude")
    .model(Model.CLAUDE_OPUS_5_6)
    .build();

CompletableFuture<Message> message = client.messages().create(params);
message.join();
// Close the client only after this point
```

If the tool sends several requests, wait for all of their futures, and only then close the client.